Someone who wants Claude to work from their documents, whether by reading them, searching them, or drawing structured data from them, can add a plugin from the Claude marketplace for that job. Its goal is to convert documents into agent-ready context for Claude. The plugin is called LlamaParse, after the service it links Claude to, and it cannot be used without an account on LlamaParse.